**Review comments on a summarizer that builds a Claude client for every call (Ruby SDK)**

The change under review calls the Claude API through the Anthropic Ruby SDK from many threads:

```ruby
def summarize(text)
  anthropic = Anthropic::Client.new
  anthropic.messages.create(
    max_tokens: 1024,
    messages: [{role: "user", content: "Summarize: #{text}"}],
    model: Anthropic::Model::CLAUDE_OPUS_5_6
  )
end
```

**Comment 1, on `Anthropic::Client.new`.** Please move this line out of the method. Each `Anthropic::Client` owns a separate HTTP connection pool, sized 99 by default, so this version creates a new pool on every call. For most settings the recommendation is a single client per application:

```ruby
ANTHROPIC = Anthropic::Client.new
```

**Author's reply.** I wanted to stop threads from sharing an object.

**Comment 2.** Sharing this particular object is fine, since `Anthropic::Client` instances are threadsafe. One consequence deserves a code comment: once every pooled connection is checked out, later requests wait for one to come free, and that queue time counts toward the request timeout.

**Comment 3.** Your caution does apply to the rest of the library. Unless otherwise specified, the SDK's other classes put no lock around their underlying data structure. Keep parameter and response objects local to one thread, as this method already does, or synchronize access to them yourself.

**Comment 4.** The description says the parent process forks a child for nightly exports. Thread safety and fork safety are separate properties. A client is fork-safe only while it has no in-flight HTTP requests, meaning requests that have started and not yet finished. Let outstanding `summarize` calls complete before that fork happens.